**Subagents and context in Claude Code**

A subagent in Claude Code carries out research in its own separate context window. The large files it reads stay in that window and out of the main conversation's context. What returns to the main session is a summary plus a small metadata trailer. In one illustrative example session, the subagent used 9,890 tokens in its own window, and its summary added just 420 tokens to the main context. Those figures are examples, and actual counts differ between sessions.